**Q: We manage skills through the Skills API. I assumed Claude's activity log only captures writes, so downloads of a skill's content would be invisible. True?**

Downloads are recorded too. The Claude Compliance API's activity feed (`GET /v1/compliance/activities`) has three types for skill versions:

- `platform_skill_version_created`, logged when a version is created via `POST /v1/skills/{skill_id}/versions`.
- `platform_skill_version_deleted`, logged when a version is deleted via `DELETE /v1/skills/{skill_id}/versions/{version}`.
- `platform_skill_version_content_downloaded`, logged when a version's content is downloaded through the Skills API.

To list only the downloads, filter on the third:

```http
GET /v1/compliance/activities?activity_types[]=platform_skill_version_content_downloaded
```

Passing all three values in `activity_types[]` gives you creations, deletions and downloads together.